**Cloudinary plugin for Claude**

The Cloudinary plugin is listed in the Claude plugin marketplace on claude.com, and it brings Cloudinary's media management platform into Claude. With it installed, a user can upload images and videos, organize them, apply transformations and optimize them by asking in natural conversation. All of this work happens inside the chat, so the user does not need to leave the conversation to manage media.